When colleagues use Claude Code and the Console under the same organization as an audited application, their activity is counted in the organization's usage and cost totals. Removing it means restricting both the `/usage` and `/cost` reads of the Usage and Cost Analytics API to the relevant products, which is done with `products[]` set to `messages_api`, `message_batches_api` or `managed_agents_api`. The narrower number can understate spend, since product-less rows and traffic credited to some different product are dropped too. Running the same query without `products[]` and comparing the two totals shows how much was left out.